Group visibility, in Claude's beta feature for sharing projects with groups on Enterprise plans, controls who can find a group in the sharing picker. It does not control who can reach a project that is already shared, so group members can open such a project even if the group isn't visible to their organization. A separate limit does apply: members get access only if they also belong to the organization that owns the project. A group can span child organizations, but a shared project stays scoped to its own organization.